**JSON validation and JSON parse messages in Claude Code hook errors**

A JSON validation message in a Claude Code hook error notice means that the hook's stdout parsed as JSON but failed schema validation. A JSON parse message means that the stdout looked like a JSON object but wasn't valid JSON. Both happen even when the hook exits 0. To fix a parse failure, build the payload with a JSON encoder such as `jq` instead of string concatenation, so that quotes and backslashes inside values are escaped:

```bash
jq -n --arg reason "$REASON" '{decision: "block", reason: $reason}'
```